**Combining several agents, memory and a sandbox of your own**

Running multiple Claude agents together, giving them memory stores and hosting the sandbox yourself is a plan that touches three beta features. The self-hosted part needs extra reading first, namely the memory store and worker entries under "Features not supported" for the offering. Cloud sandboxes are the other sandbox choice, likewise beta. All of this describes Claude Managed Agents on Claude Models on Google Cloud (Anthropic managed), whose beta multiagent orchestration includes dynamic workflows and session threads.